`cmek_preserve` is the Access Transparency event type that records content preservation, meaning that Anthropic has kept specific content beyond the standard retention window. It is written to the Compliance API Activity Feed when content is preserved, whether a human reviewer or an automated safety pipeline initiated the preservation. This makes it the one Access Transparency event that automated processing can initiate, since `anthropic_access` events record only human views.